Late in the afternoon, a freelance web developer finishes a comment form and a login page for a client's shop. He wants a quick check for obvious holes before he commits, without leaving his terminal. In Claude Code he can run this command:

```
/security-review
```

As Anthropic's guide "Scaling agentic coding across your organization" describes it, `/security-review` runs ad-hoc security analyses from the terminal before code is committed. It uses a specialized security-focused prompt that checks for common vulnerability patterns, including SQL injection risks, cross-site scripting (XSS) vulnerabilities, authentication and authorization flaws, insecure data handling, and dependency vulnerabilities. XSS and authentication flaws are both on that list, so the check covers patterns that matter for his form and his login page. Anthropic recommends using Claude Code alongside existing security tools rather than in place of them.